A marketing coordinator, Lucía, spends much of her week on small additions to her team's shared workspace: a chart here, feedback on a draft there, a brochure attached to the right item. She is curious whether an AI assistant could take part in that kind of work.

Her team uses Fibery, a modular work platform, and the Fibery plugin for Claude connects Claude to a Fibery workspace. The plugin's listing in the Claude marketplace names tools in all three areas. For tabs there are `add_chart_tab`, `add_metric_tab` and `add_table_tab`. For comments there are `add_comment`, `add_inline_comments` and `add_suggestion_comments`. For files there are `add_file_from_url` and `attach_files`. Going by the names, Lucía's chart corresponds to `add_chart_tab`, her draft feedback to the three comment tools, and her brochure to the two file tools.